**Common patterns for the regex tool search variant**

The regex variant of the Claude API's tool search tool, `tool_search_tool_regex_20251119`, has Claude 4.5 and later models locate tools by writing Python `re.search()` patterns. Three common patterns show the range:

- `"weather"` matches tool names and descriptions that contain "weather".
- `"get_.*_data"` matches tools such as `get_user_data` and `get_weather_data`.
- `"database.*query|query.*database"` matches the two words in either order.

Claude writes these patterns itself, and the API runs them against the tool definitions supplied in the request.